# Advice column: "My stream fails after a quiet spell"

*I switched my longest Claude API calls to streaming in the Anthropic Python SDK. Sometimes a stream starts, goes quiet and then fails. Should I just change the client's timeout?*

Switching made sense. The streaming Messages API is worth considering for longer-running requests, and a large `max_tokens` without streaming is best avoided: some networks might drop idle connections after a period of time, leaving you with a failure or a timeout and no response from Anthropic.

You may be meeting the stream's own default limit. After a stream has begun, the SDK fails it once 5 minutes pass with no data. The narrow fix is to give `with_options()` a `timeout` for that streaming request, where `None` means no limit:

```python
stream = client.with_options(timeout=None).messages.create(
    max_tokens=1024,
    messages=[{"role": "user", "content": "Hello, Claude"}],
    model="claude-opus-5-6",
    stream=True,
)
```

A client-level `timeout` reaches further, since it also changes the limit for non-streaming requests. Those time out after 10 minutes by default. `Anthropic(timeout=20.0)` would set 20 seconds for all requests, while `client.with_options(timeout=5.0).messages.create(...)` affects only the call it is attached to.

If you do want a client-wide setting and a single float is too coarse, `timeout` also takes an `httpx2.Timeout` object:

```python
import httpx2
from anthropic import Anthropic

client = Anthropic(
    timeout=httpx2.Timeout(60.0, read=5.0, write=10.0, connect=2.0),
)
```